"Nothing else was touched, so I'm finished," says the developer of a marina's berth-booking assistant. He corrected a wrong address, asked an administrator for two setup credentials along the way, and got a successful test call.

One task remains. After a domain or ID correction on a Claude Enterprise MCP tunnel, revoking the setup tokens obtained for the correct tunnel is always required, whether or not another tunnel was involved. A setup token is the credential given to the tunnel's setup component. An Owner (Owner or Primary Owner) opens the correct tunnel's page from **Organization settings > Tunnels** in claude.ai and revokes each such token under **Setup tokens**. A token that is already revoked needs nothing further. On Helm, he also deletes any `tunnel-setup` Secret. On a research preview tunnel, this procedure applies from release 3.0.0 onward.